Screen space is tight for Lena, who writes firmware on a small laptop. The controls stacked over her Claude Code prompt take up rows she wants for reading output, yet she sometimes needs to reach them from the keyboard.

Those controls sit in the band above the prompt, the shared strip where mods draw buttons, input fields and selects. Two shortcuts in the `Chat` keybinding context manage it. Ctrl+X Ctrl+A runs `abovePrompt:toggle`, which collapses the band to a one-row hint, and pressing it again expands the band.

Ctrl+X Tab runs `abovePrompt:focus`. It moves keyboard focus into the band, then to each open pane that a mod has drawn, and from the last pane back to the prompt. Both key sequences are defaults, and Lena can run `/keybindings` to assign others in a `Chat` block of `~/.claude/keybindings.json`.